**The opening `---` in a Claude Code `SKILL.md`**

The opening `---` marks the start of a Claude Code skill's YAML frontmatter, the block that configures the skill. It must be on the first line of `SKILL.md`. If it appears anywhere lower, Claude Code treats the entire file as skill content, including the `---` markers themselves. A correct file begins like this, with nothing above the marker:

```yaml
---
name: my-skill
description: What this skill does
---
```